**If I add a warehouse credential for a Claude Tag connector, does it get copied into the sandbox where Claude runs code? And can I view it again later?**

No to both. Credentials provisioned for Claude Tag connectors aren't placed in the session sandbox, the isolated environment built for each Slack thread. They live in a credential store, which holds the credentials of the connectors an admin added, and a saved credential is never displayed again. When Claude's work sends a matching request outward, it crosses Agent Proxy, the network boundary between the sandbox and everything else. Agent Proxy retrieves the credential only at the moment of injection and attaches it to the request at that boundary, outside the sandbox.